**Can we disable Claude Desktop extensions company-wide without an MDM tool?**

*No MDM here. What happens to extensions people already have?*

On the Enterprise plan you can. An owner opens Organization settings > Plugins > Connectors and chooses "Block all desktop extensions." Extensions that members already installed in Claude Desktop stop working, and nobody can install new ones. The control is in beta and needs Claude Desktop 4.29.0 or later. Two limits apply. It follows the account, so it doesn't cover someone signed in with a personal account. And if a policy on a particular computer sets the matching key, that policy wins on that computer, even when it's less strict than the block.